A freelance SEO consultant is comparing tools for client work and wants an exact list of what she gets before adding anything to Claude. The Windsor.ai for Organic Traffic plugin in the Claude marketplace includes six skills. Three are named for a single Google data source: `google-analytics-4`, `google-business-profile` and `google-search-console`. The fourth, `organic-traffic-get-started`, handles setup through to a first answer. The fifth, `organic-traffic-insights`, reports, ranks, compares and trends traffic across several sources. The sixth, `seo-tools`, reads data from Semrush, Ahrefs, SE Ranking, Serpstat, Bing Webmaster Tools and PageSpeed Insights. To judge the fit, she can match each client's accounts against these six names: a client with a Google Business Profile maps to `google-business-profile`, and one with an Ahrefs account maps to `seo-tools`.